A veterinary-clinic software company tracks what each credential may do in a hand-kept spreadsheet, and the sheet has drifted out of date. The developer cleaning it up wants a place to see permissions and remove leftovers.

For Compliance Access Keys, which are the scoped keys for the Compliance API, that place is claude.ai. Under **Organization settings**, **API** opens the API settings page (`claude.ai/admin-settings/api-access`). Its **Keys** section has a **Scopes** column that shows what each key carries, and unwanted keys are deleted in that same section.

Console Admin API keys live in the Claude Console instead. The **Admin keys** page at `platform.claude.com/keys/admin-keys` lists them and is where they are deleted. These keys have no selectable scopes. A Console Admin API key is given its Compliance API scopes when it is created, so the creation time is the detail worth recording.